**I want the temporary token I generate for Claude Platform on AWS to last through a 24-hour job. Can I just request a longer duration?**

You can't get 24 hours. A short-term API key, the time-limited bearer token generated from AWS credentials, has a default lifetime of 12 hours, and 12 hours is also the ceiling. The lifetime is capped at whichever of three limits is smallest: the duration you request, the expiry of the AWS credentials used to generate it, and 12 hours. A 24-hour request is therefore held to 12 hours at most. If your AWS credentials expire in one hour, the token lasts no longer than that hour. Requesting a duration can shorten the lifetime but never push it past the other two limits.